# Worked Example: Titling a Session on Google Cloud (Anthropic Managed)

A support team runs Claude Managed Agents on Google Cloud (Anthropic managed) and wants one session to carry the title "Order #1234 inquiry". The beta Update Session operation does this, and the request can be assembled piece by piece.

The URL begins at `https://claude.googleapis.com`. Its path first names the project (`/v1/projects/$ANTHROPIC_GOOGLE_CLOUD_PROJECT`), then the location (`/locations/global`), then the workspace (`/workspaces/$ANTHROPIC_GOOGLE_CLOUD_WORKSPACE_ID`). After these comes `/invoke`, followed by the ordinary API path `/v1/sessions/$SESSION_ID`. The workspace ID sits in the path, and the call includes no `anthropic-workspace-id` header, whereas the equivalent Claude Platform on AWS call does send one.

For credentials, the team uses a Google access token from application default credentials. The shell runs `gcloud auth application-default print-access-token` and places the output in an `Authorization: Bearer` header.

Put together, the request reads:

```bash
curl https://claude.googleapis.com/v1/projects/$ANTHROPIC_GOOGLE_CLOUD_PROJECT/locations/global/workspaces/$ANTHROPIC_GOOGLE_CLOUD_WORKSPACE_ID/invoke/v1/sessions/$SESSION_ID \
    -H 'Content-Type: application/json' \
    -H 'anthropic-version: 2026-10-21' \
    -H 'anthropic-beta: managed-agents-2026-04-01' \
    -H "Authorization: Bearer $(gcloud auth application-default print-access-token)" \
    -d '{
          "title": "Order #1234 inquiry"
        }'
```

The body needs no Google-specific adjustment. The same `{"title": "Order #1234 inquiry"}` payload appears unchanged in the calls to `api.anthropic.com` and to Claude Platform on AWS, and in all three it sets the session's human-readable title.